When organization-provided remote MCP servers don't appear in Claude Code, check where they were defined and where the session runs. A definition in `~/.claude/settings.json`, `.claude/settings.json` or `.claude/settings.local.json` is ignored with a warning, because only managed settings count. The Claude Desktop app's Cowork sessions, and its Code tab on a third-party deployment, don't read the definition either. These limits belong to the `managedMcpServers` key, which requires Claude Code v2.1.259 or later.